**Q: Saved my config, but no server shows up in Claude Desktop. Doesn't it pick up changes automatically?**

Saving the file isn't enough. After you save `claude_desktop_config.json`, the file that lists your local Model Context Protocol (MCP) servers, completely quit Claude Desktop and then start it again. The application needs that restart to load the new configuration and to start the MCP server.

If a server such as the Filesystem Server is still missing after a full restart, check the JSON syntax of the file, and make sure that the file paths in it are valid and absolute rather than relative.